`pincode_updated` is a customer SDK event in Zoom Cobrowse, and the Cobrowse runbook of the Zoom plugin for Claude treats it as the source of truth for the session PIN. The runbook says to use the value from this event as the only user-facing PIN and to have the agent join with that same PIN. Provisional or debug PIN values taken from backend records should not be shown.